Insurance quote sites change their page titles and addresses at every step, so a comparison agent keeps asking for the list of open pages just to stay current. Those extra calls are avoidable with the browser use tool (`browser_toolset_20260801`).

On members other than `new_tab`, `switch_tab`, `close_tab` and `list_tabs`, a successful result may optionally include a `browser_state` block, your application's structured report of tab state. Send one when a tab opened or closed, the active tab changed, a title or URL changed, or you have `state_changes` to report. Always list the complete `tabs` inventory, never only the differences.

When the result also has text, the API appends a Tab Context footer, and Claude gets the new state with no `list_tabs` call. Attach the block liberally: identical tab state isn't rendered again on later results, so doing so costs nothing.